To put a new resource on a session in the Claude API beta, a client sends a POST request to the session's resources path:

```
POST /v1/sessions/{session_id}/resources
```

That request is the Add Session Resource endpoint. To see which resources a session has, the client keeps the path unchanged and switches the method to GET:

```
GET /v1/sessions/{session_id}/resources
```

This second request is named List Session Resources. Neither path contains a resource ID; both need only the session ID.